Two things stay visible to Claude when a person takes over its browser: whatever the person enters, and every page left open at the moment control returns to Claude. What Claude loses in the meantime is the ability to operate the browser. So a person who signs in to a site during that time isn't doing so out of Claude's view. This behavior applies to the cloud browser, which runs on Anthropic's servers and is in beta, with a gradual rollout on Pro, Max, and Ultra.